The digest skill in Anthropic's Enterprise Search plugin covers what Claude should do when a connected source fails or is unreachable. Claude is to name the one it could not reach and list those that were included, using this note:

```
Note: Could not reach [source name] for this digest.
The following sources were included: [list of successful sources].
```

A single failure is not supposed to stop the digest; Claude is told to produce the best digest possible from whatever is available.